A backend engineer at a logistics firm notices that his MCP server quietly repairs encoded header values whose closing `=` has been cut off. He wonders whether that leniency is acceptable.

It isn't, under SEP-2243 (created 2026-02-04, Final), the Model Context Protocol proposal that mirrors request fields into HTTP headers on the Streamable HTTP transport. A Base64-wrapped value with invalid padding, such as `=?base64?SGVsbG8?=`, MUST be rejected by the server with HTTP 400 and the `HeaderMismatch` error code. The correctly padded form of that value is `=?base64?SGVsbG8=?=`. The SEP prints the error code as `-32001`, but it was later reassigned, so a server built against the current MCP specification returns `-32020`. An intermediary, meaning a network component such as his company's proxy, MAY also reject the value with a 400 status code, although it has no obligation to.